Can a handler retrieve a Claude API user profile too soon after a webhook and see the state from before the change? It can't, because Anthropic sends the event only once the profile reflects the change, so the retrieved profile shows that change or a later one. An ended ban, for instance, is already missing from the `enforcement_actions` list when the handler processes `user_profile.enforcement_action_resolved`. This event belongs to the organization webhooks beta, and its delivery isn't live.